**My token logger shows zero input and zero output for the compaction message. Was it free? And where's the summary?**

Those zeros don't reflect the cost; you are reading the wrong field. In the Anthropic Ruby SDK's beta tool runner with the `compact-2026-09-04` beta, the compaction response always has top-level `usage.input_tokens` and `usage.output_tokens` of 0. What the compaction cost is reported in `usage.iterations`.

You can recognize the message by `stop_reason: :compaction`, and the summary text sits in `message.content.first.content`:

```ruby
runner.each_message do |message|
  if message.stop_reason == :compaction
    puts message.content.first.content
    p message.usage.iterations
  end
end
```